**Messages waiting for a session that was started early**

Luis keeps a few agent sessions started ahead of time so that customers of his help desk get a quick first reply. Other sessions sometimes send notes to these spares, such as a reminder about an outage. He had assumed that such a note would arrive before the customer's question.

The spares come from `prewarm()` in the Claude Agent SDK for TypeScript, and a spare is claimed when it is put to use. Version 0.3.347 changed a claimed `prewarm()` session to deliver messages from other sessions after its first turn begins, not ahead of its prompt.

On 0.3.347 or newer, the customer's prompt comes first and the notes follow once the first turn has begun. Where Claude needs something from the very start, Luis puts it in the prompt itself and no longer depends on another session's message arriving earlier.